A company has one private Model Context Protocol (MCP) server and two audiences for it: an app built on the Messages API, and employees who work in claude.ai. Serving both takes two rounds of access and two setups, one for Claude Platform and one for Claude Enterprise. The reason is that MCP tunnels, which give Claude a path to servers in a private network, are set up per product. A company with only one of those audiences chooses the matching product. The Claude Platform version is in research preview.